Teaching an evening Python class at a community college, Oswaldo wants the smallest possible whiteboard sketch of an MCP (Model Context Protocol) server: how it comes into existence and how one function becomes a tool.

Two patterns from the Python MCP Server Implementation Guide in Anthropic's mcp-builder skill cover it. They use FastMCP, the high-level server framework in the official MCP Python SDK. The server is created by passing its name to the constructor. A tool is then registered by placing the `@mcp.tool` decorator, with a `name` and an `annotations` dictionary, above an async function:

```python
mcp = FastMCP("service_mcp")

@mcp.tool(name="tool_name", annotations={...})
async def tool_function(params: InputModel) -> str:
    # Implementation
    pass
```

Oswaldo can point out that the function takes `params`, typed as a Pydantic model that validates the input, and that it returns a string.